A sales-to-customer-success handoff can be assembled from a closed deal's history, calls and contract, laying out who's who, what was promised, what's customized and what remains open, with customer success reviewing it ahead of kickoff. Sameer Bansal, principal AI engineer at Valence, said Claude Tag does this for his company. In November 2026, when Anthropic published its Claude Tag guide for startups, Valence was still working on making that handoff smoother and was setting up briefs on customer health, open deals, blockers and next steps before each quarterly business review.